Entries like `acme/*` or `host/acme/api` have no place in a Claude Tag Bundle's read-only list, since wildcards and GitHub Enterprise repositories are for write access only. An entry like `acme/api` fits, because it follows `owner/repo` and names one github.com repository. In the beta Claude Tag API (Claude Enterprise organizations only), this list is `read_only_repositories`, which Java and PHP call `readOnlyRepositories` and C# and Go call `ReadOnlyRepositories`.